**Q: I keep seeing two product names with viaNexus vAST, one ending in "Core" and one in "Edge." Am I right that one is the bundled data and the other is the premium tier of partner data?**

Yes. NexusCore is the bundled reference data, and NexusEdge refers to the premium partner datasets. The viaNexus vAST MCP server, listed in the Claude marketplace, lets agents search and fetch both. Agents can query real-time quotes, historical stock prices, financial statements, analyst forecasts, news and global macroeconomic indicators from EIU, one of the viaNexus data partners. Corporate events are included as well, namely dividends, splits, spinoffs and IPOs.